**Missing text and unanswered calls after a migration**

Imagine a client with two symptoms: some of the agent's text never arrives in an `agent.message` event, and tool calls issued during a dropped connection never get a reply. The first comes from expecting that event for everything the agent writes. The second comes from resuming without looking at earlier events, although the client has to answer calls made in its absence. Both expectations fail in Claude Managed Agents (beta) sessions where the agent makes calls from scripts and works on while they run, the feature named async tools.